**Q: I assumed the `Stop` hook replaces `@output_guardrail` when moving from the OpenAI Agents SDK to the Claude Agent SDK. Correct?**

No. `Stop` fires after the response completes, but it doesn't rewrite output, so `@output_guardrail` has no clean hook equivalent in the Claude Agent SDK. Use a plain Python function on `ResultMessage.result`, the final answer, after the event loop has finished:

```python
import re

def has_decision_check(result: str) -> tuple[bool, str | None]:
    if re.search(r"\b(approv|flag|review)", result, re.IGNORECASE):
        return True, None
    return False, "I couldn't reach a clear approve/flag decision. Please resubmit."
```

With events collected in a `messages` list, call `has_decision_check(messages[-1].result or "")`, and show the override message in place of the answer when the first value is `False`. This stem match is deliberately permissive for a demo, so tighten it for production.